Read-aloud permission and partner/echo reading come first, together with comprehension scaffolds, when a grade 3–5 English language arts lesson is differentiated without formative data; pre-teaching vocabulary is the next lever. The assumption behind that order is a below-level student who decodes with adequate accuracy but has low automaticity. The ELA reference that Claude loads in Anthropic's `k12-lesson-differentiation` skill calls this default profile for grades 3–5 a fluency ceiling.